Unsure whether the second storage field matters, a developer of a theater chain's internal programming assistant decides to drop in a scratch bucket and blank the field later if it proves unnecessary.

That field, **Safety Case and Transcript storage**, deserves the real bucket. For Enterprise Frontier Safeguards (EFS, in beta) on Claude Platform on AWS, it sets where Anthropic sends the Transcripts and Safety Cases that your team reads. After a bucket is saved there, the setting can't be cleared while the workspace stays on EFS, and moving to another bucket means asking your Anthropic account team first.

Skipping it isn't an option either. EFS requires a bucket in this setting even when the Claude Console marks it optional. Left empty, the save might fail, or Anthropic Human Review, which should be off under EFS, might stay on.